**How an HTTPS origin entry matches URLs**

An HTTPS origin entry in the **Allowed link URIs** field of a Claude Connectors Directory listing, such as `https://docs.example.com`, matches any `https://` URL whose hostname is exactly `docs.example.com`. The comparison is case-insensitive, and the port isn't compared. Subdomains are not matched implicitly, so a connector whose MCP App links to several subdomains needs a separate entry for each one.